Claude Opus 5.5 can run at fast speed on several platforms, yet one Google Cloud platform does not list it. That platform limits the faster setting to Messages API requests and to three models, namely Claude Opus 5.6, Claude Mythos 5.2 and Claude Fable 5.2, with no entry for Managed Agents. These are the terms of fast mode (up to 2.5x higher output tokens per second, set with `speed: "fast"`) on Claude Models on Google Cloud (Google managed). The separate Anthropic managed platform on Google Cloud does list Claude Opus 5.5.